**Hi, I'm new to Claude Tag. Our admin turned on something called read-only mode, yet a teammate changed how Claude replies in a channel. I thought all the settings were frozen?**

Some settings stay open. Read-only mode refuses many of the manual changes that people make in claude.ai and Slack, but a change to reply mode (`reply_mode`) is allowed, so your teammate's edit going through is normal.

A second group also stays editable: Claude Tag settings that the API doesn't manage. An organization owner can change those, and so can other people who are able to save the setting on a channel. If your team set `reply_mode` through the Claude Tag API (in beta, for Claude Enterprise organizations only), the later manual change replaces that value.